# Worked example: making a service account a workspace admin

Suppose a Terraform configuration already defines a workspace as `anthropic_workspace.example_workspace`, and a service account needs the admin role in it. The Anthropic Terraform provider, currently in public beta, documents this case with its `anthropic_workspace_service_account` resource:

```terraform
resource "anthropic_workspace_service_account" "example_workspace_service_account" {
  workspace_id       = anthropic_workspace.example_workspace.id
  service_account_id = "svac_01SDCCSbTxrXDpWc1phhtcfK"
  workspace_role     = "workspace_admin"
}
```

**The workspace line.** Instead of a fixed string, `workspace_id` takes its value from the `id` of the other resource. If that value changes, this membership resource is replaced, meaning destroyed and re-created, because `workspace_id` cannot be updated in place.

**The account line.** The value of `service_account_id` is a sample tagged ID with the `svac_` prefix, and a real configuration uses the ID of its own service account. Swapping in another ID later also triggers a replacement.

**The role line.** The example assigns `"workspace_admin"` through `workspace_role`.

**What the block leaves out.** Nothing in it says who created the membership, because that information is read-only. It is reported in the `created_by_actor_id` attribute as a tagged ID of the form `user_...` or `svac_...`. The block also does not set `implicit`, a read-only Boolean that is true only for the default-workspace membership that a service account has when it has no explicit one. Such an implicit membership carries the role `workspace_user` and cannot be removed.